An internal-tools advocate at a large retailer has one team that likes a new AI agent and several others that have never looked at it. He wonders how other companies got such a tool to travel from one group to the next.

In Anthropic's case study of Carvana, the online car retailer, Claude Tag spread organically across the company. Claude Tag is an AI agent that works in Slack, where it investigates alerts and issues. Carvana teams shared its successful investigations in open Slack channels. Because those channels were open, other teams could see how Claude Tag worked, and from what they saw they identified additional use cases of their own.